**Computer use in Claude Desktop**

Computer use is the capability that lets Claude operate apps on your computer directly, by clicking, typing, and navigating your screen. It functions only while Claude Desktop is open. Pro, Max, and Ultra plans include it. On Team and Enterprise plans, computer use is in beta for some organizations and works once an Owner turns it on. The default safeguard in which Claude asks before permanently deleting files in connected folders does not cover computer use.